URL encoding is required for the prompt in a Claude Code deep link, the `claude-cli://` URL that opens a terminal session, because the prompt travels as part of the URL in the `q` parameter. To get the encoded value, run the prompt text through `encodeURIComponent` in a browser console, or use any URL encoder. The prompt "review open PRs" ends up like this:

```text
claude-cli://open?repo=acme/payments&q=review%20open%20PRs
```